**One codebase with both MCP components: a teaching choice**

Having both halves of the Model Context Protocol (MCP) in one place lets a learner see the interaction between a client and a server. In real-world work that arrangement is not typical, since a developer generally writes either the MCP client or the MCP server. Education is the sole reason the two share a codebase in the command-line chatbot built during "Claude with Amazon Bedrock", a course on Claude Academy.